**Why is Claude Cowork asking me questions before it starts my market sizing?**

*I sent my prompt and expected it to go straight to work. It came back with questions. Did I write the prompt badly?*

Not necessarily, since this is expected behavior. After your initial prompt in Cowork, the workspace in Claude, Claude may ask about things like market focus, geographic scope, time horizon and any assumptions you already hold. It then builds a plan, which you can review in the sidebar. The questions and the plan help Claude produce a more targeted, finished analysis with less back-and-forth, so answer them as specifically as you can.